**What does a healthy turn look like once cache diagnostics is on? I want to know what success is before I hunt for failures.**

On the Claude API's Messages API, a healthy turn shows two things together: the response's `diagnostics` field is `null`, and `usage.cache_read_input_tokens` is high. That combination means the prompt cache hit. The `null` says that nothing diverged from the previous request before the last cache breakpoint, and the token count shows that the cache was read.

This reading holds only when the turn passed a real response `id` as `diagnostics.previous_message_id`. A first turn sent with `previous_message_id: null` also returns `null`, as does a request that omitted the `diagnostics` object. Don't confuse it with `{"cache_miss_reason": null}`, which means the comparison was still running.